Getting telemetry out of Claude Code sessions in the Code tab of Claude Desktop is done through managed settings, not through the Cowork monitoring form in the admin console. Where a session picks up managed settings depends on whether it is a local, cloud or SSH session, so the values must be delivered where that session type reads them. The values go in the managed `env` block: `CLAUDE_CODE_ENABLE_TELEMETRY` together with the `OTEL_*` variables.